**Comparing `state` and `updated_at` on an Anthropic telemetry destination**

The `anthropic_beta_telemetry_destination` data source in the Anthropic Terraform provider reads an OpenTelemetry destination, an OTLP/HTTP endpoint that receives exported spans. Its read-only attributes are `id`, `display_name` (null if no name was set), `created_at`, `updated_at`, `endpoint_url`, `header_names`, `traces`, `workspaces`, `state` and `delivery_health`. Two of them answer related but distinct questions.

**`state` answers: does it receive deliveries?** The attribute nests `enabled` and `disabled`. Under `disabled` sits `reason`, which records whether a caller or the API turned the destination off and, when it was the API, the cause. The nested options of `state.disabled.reason` are `caller`, `invalid_address`, `redirect` and `sustained_failure`, and the whole is read-only. Terraform leaves `state` unchanged.

**`updated_at` answers: when did it last change?** It holds the time of the latest change to the destination's configuration or state. Not every event counts:

| Event | Does `updated_at` change? |
|---|---|
| A change to `delivery_health` | No |
| An update that sets a header value to something new | Yes |
| An update that sets a header value identical to the old one | Yes |
| Adding or removing a single workspace on the destination's list | No |
| An update that changes the workspace list | Yes |

The two attributes overlap at one point. Since `updated_at` covers changes to state, it moves when `state` does. It cannot say which kind of change happened, because a configuration update moves it as well, and it says nothing about delivery results.